**Q: Can I force our Claude Tag self-hosted Agent Proxy to stop accepting secrets that Anthropic stores? What breaks?**

You can. The proxy accepts secrets from your organization's settings by default, and you can set it to refuse them. Anthropic then refuses requests through that proxy that need any of these:

- Saved secrets
- Header values set in a rule
- Tokens for an OAuth sign-in
- Tokens made from a saved private key or service account key

Two things keep working. Credentials that use a secret reference, meaning the id of an entry in the proxy's secrets file, still function. The proxy also still gets the Anthropic API tokens that it keeps for runners and sessions.